**Pre-release checklist: OpenTelemetry in a Rust service that calls Claude**

Work through this list before shipping a service that traces the Anthropic Rust SDK.

1. **The feature is enabled.** Install with `cargo add anthropic --features opentelemetry-0_33`, and keep the OpenTelemetry crates at the version in the feature's name, 0.33.

2. **Content capture is a deliberate choice.** Out of the box the content mode is `metadata_only`, meaning spans contain no prompts or responses. Select `content` with `Traces::content_mode()` in code, or with `ANTHROPIC_OPEN_TELEMETRY_TRACES_CONTENT_MODE=content` in the environment.

3. **Every setting has a known home.** Four settings exist both in Rust and as environment variables:

| Purpose | Rust | Environment variable |
| --- | --- | --- |
| Spans off for a client | `.open_telemetry(false)` | `ANTHROPIC_OPEN_TELEMETRY=false` |
| No trace context or baggage headers | `OpenTelemetry::propagation()` | `ANTHROPIC_OPEN_TELEMETRY_PROPAGATION=false` |
| Prompts and responses in spans | `Traces::content_mode()` | `ANTHROPIC_OPEN_TELEMETRY_TRACES_CONTENT_MODE=content` |
| Content limit per span | `Traces::max_content_bytes()` | `ANTHROPIC_OPEN_TELEMETRY_TRACES_MAX_CONTENT_BYTES` |

4. **Code-only settings are handled in code.** `.conversation_id()` links calls into one conversation, and `OpenTelemetry::tracer_provider()` picks the provider (the object that creates spans and passes them to the exporter). Neither has a variable.

5. **Nobody expects code and environment to combine.** Passing `.open_telemetry()` to the client overrides the variables as a group, nested keys included. Suppose the code sets only a tracer provider while the deployment sets the content mode variable to `content`. The omitted content mode falls back to its default, and spans stay `metadata_only`. When the client receives `.open_telemetry()`, state every non-default value there.